**Every JSON file is suddenly off limits**

On a company-managed workstation, a game developer named Luca asks Claude Code to update a level definition stored as JSON inside his project. The write fails with a message about settings files, although the file has nothing to do with configuring Claude Code. The message ends like this:

```text
While a managed settings folder cannot be resolved, any .json file counts as one.
```

The cause is a combination of two things. `permissions.blockWritesOutsideWorkingDirectories` is on, and under that setting Claude Code blocks Claude's writes to settings files, since a settings file can lift the block. At the same time, Claude Code can't work out where the `managed-settings.d/` folder leads. While both hold, Claude Code counts any `.json` file as a settings file and refuses Claude's writes to it. Luca should ask his administrator to check the `managed-settings.d/` folder.